**Q: My Linux bot will join password-protected Zoom Video SDK sessions. I believe "password needed" and "password wrong" are separate callbacks with the same argument type. Right?**

Yes. The Zoom plugin's Linux session-join example (anthropics/knowledge-work-plugins) lists two password events on `BotDelegate`, its subclass of the `IZoomVideoSDKDelegate` callback interface. They are `onSessionNeedPassword` and `onSessionPasswordWrong`, and each receives one `IZoomVideoSDKPasswordHandler*`:

```cpp
virtual void onSessionNeedPassword(IZoomVideoSDKPasswordHandler* handler) override;
virtual void onSessionPasswordWrong(IZoomVideoSDKPasswordHandler* handler) override;
```

One detail matters when copying BotDelegate.h: both methods appear twice in it. They are declared as above under the "Password events" comment, and they are listed again with empty `{}` bodies under the comment "Minimal stubs for required callbacks".